**How `get_alerts` fetches its data in Ruby**

`get_alerts`, in the Ruby version of the Model Context Protocol (MCP) weather server tutorial, upcases the state code and requests active alerts from the National Weather Service (NWS). `NWS_API_BASE` is `"https://api.weather.gov"`, and the tutorial's helper `make_nws_request` returns parsed JSON or `nil` on failure. Unless the response is a Hash with a `features` key, the tool returns `error_response`, a helper that builds a result marked as an error.

```ruby
state_code = state.upcase
data = make_nws_request("#{NWS_API_BASE}/alerts/active/area/#{state_code}")
return error_response("Unable to fetch alerts for #{state_code}.") unless data.is_a?(Hash) && data["features"]
```